**Swapping the model name can change more than the model**

Suppose a service edits only its model ID and sends no effort value. Each Claude model brings its own default effort level, and those defaults are not uniform, so token spend may now follow a level that nobody picked. What makes a good starting point also shifts with the model and the kind of work. Developers avoid this by writing the level into the integration, which in the Messages API means filling in `output_config.effort`.